A research group tracking coral reef studies has access to Claude Mythos Preview and wants it to read newly published findings online. Their engineer assumes that every platform offering internet lookups for Claude also offers them for this model.

For `claude-mythos-preview`, the list is shorter. The web search tool, which gives Claude real-time web content with cited sources, is supported for Claude Mythos Preview on three platforms:

- the Claude API
- Claude Models on Google Cloud (Google managed)
- Microsoft Foundry

Claude Platform on AWS and Claude Models on Google Cloud (Anthropic managed) support web search in general but are not among those three.

The choice also affects dynamic filtering, in which Claude runs code to trim results. Claude Mythos Preview supports it with `web_search_20260209` or later, but Google managed deployments offer only basic `web_search_20250305`. Filtering is available on the Claude API and on Foundry deployments hosted on Anthropic.